Becoming "the reference operating model for enterprise AI transformation in Europe" is the goal set for a Claude-powered delivery model that brings data infrastructure, in-house AI products and production agents into one governed engagement. The executive who stated it said that this aim, rather than adding more AI to the company itself, defines the roadmap. He is Marco Di Dio Roccazzella, Global Managing Director of the Data and AI Business Line at Milan-based JAKALA, and the model is JAKALA's AI Factory, as described in Anthropic's case study.